A veterinary clinic's scheduling software needs a reminder for dental checkups. The coding agent, running Claude Fable 5.2, writes it by copying the vaccine-reminder function almost line for line. The prompt described only the task.

That result fits how Claude Fable 5.2 treats code ownership, meaning whose code the prompt says it is. Anthropic's tests on small coding tasks found two patterns:

- With no word on ownership, or with the code base presented as someone else's, the model tended to extend the existing structure, even when that meant repeating code.
- With the code base described as the model's own, it often merged duplicates and sometimes fixed related problems without being asked.

If the clinic's developer wants the reminders merged, the prompt should say that the code base is the model's own. A developer who wants minimal change should leave that statement out.